`isThinking()` and `asThinking()` form a check-and-unwrap pair on `ContentBlock`, the response block type in the Claude API Java SDK. The first returns a boolean; the second unwraps the block and throws if it is some other variant. They are the alternative to `.thinking()` and `.text()`, which return `Optional<T>` and fit `.ifPresent(...)` or `.stream().flatMap(...)`.

```java
if (block.isThinking()) {
    System.out.println(block.asThinking().thinking());
}
// Optional style
block.thinking().ifPresent(t -> System.out.println(t.thinking()));
```